**Selective and plain CRM lookups in the Small Business plugin**

When a lookup is selective, a skill in Anthropic's Small Business plugin turns to a query: `executeCOQLQuery` in Zoho CRM, or SOQL through the query operation in Salesforce. A plain text lookup uses `searchRecords` in Zoho CRM and `search_crm_objects` in HubSpot. Both kinds of Salesforce lookup follow one sequence of `discover`, then `describe`, then `dispatch_readonly`, and the plain kind begins by running `discover` for "search records". These routes make up the "Free-text search" row of the field mapping in the plugin's `crm-of-record.md`.